Claude Academy's tutorial on financial analysis workflows recommends testing a workflow on smaller datasets before scaling it to a full analysis. The workflows in question have Claude retrieve data from integrated providers, analyze it, and create a deliverable such as an investment memo, a presentation or an interactive dashboard. The advice is to run that sequence on less data first and expand it afterward.